**Side by side: two ways to write an entry in the Claude API `tools` list**

The `tools` parameter of a Messages API request tells Claude what it can call. The shape of an entry depends on the kind of tool.

| | Web search (server tool) | Your own function (client tool) |
|---|---|---|
| Fields | versioned `type`, `name` | `name`, `description`, `input_schema` |
| Who executes the call | Anthropic | your application |

The web search entry is short. This Python SDK request is complete:

```python
import anthropic

client = anthropic.Anthropic()
response = client.messages.create(
    model="claude-opus-5-6",
    max_tokens=4096,
    tools=[{"type": "web_search_20260209", "name": "web_search"}],
    messages=[{"role": "user", "content": "What's new in deep-sea exploration?"}],
)
print(response.content)
```

The search happens on Anthropic's infrastructure, and the cited results come back in this same response.

A function of your own needs more explanation:

```python
{
    "name": "get_weather",
    "description": "Get the current weather for a given location.",
    "input_schema": {
        "type": "object",
        "properties": {
            "location": {
                "type": "string",
                "description": "City and state, e.g. San Francisco, CA",
            }
        },
        "required": ["location"],
    },
}
```

Inside `input_schema`, the outer `"type": "object"` holds a `properties` map with one entry for each argument. Here `location` is declared as a string, and its description shows the expected format by example. The `required` list names the arguments that the tool needs.

The top-level `description` does real work, because Claude determines when to call a tool from the user's request together with that description. For both kinds of entry, what Claude produces is a structured call. Anthropic carries it out for a server tool, while your application carries it out for a client tool such as `get_weather`.